Yuki wants to tell her data-pipeline agent which kinds of tools exist, but she relies on the built-in Claude Code prompt and doesn't want her one extra sentence to wipe it out.

In the Claude Agent SDK, the `claude_code` system prompt preset combined with `append` handles this. Her text is added to the preset's prompt, which remains in place instead of being replaced. This is how to supply a list of tool categories for tool search, the feature that holds back tool definitions and lets the agent find them on demand. In TypeScript, within the `query()` call:

```typescript
options: {
  systemPrompt: {
    type: "preset",
    preset: "claude_code",
    append: "You can search for tools to interact with Slack, GitHub, and Jira."
  }
}
```

In the Python SDK the option is called `system_prompt` and takes the same three keys.